**If I run /doctor from the Kobiton Testing plugin, it only inspects things and won't alter my setup, correct?**

Correct. In the Testing plugin from the Claude marketplace, which links Claude to the Kobiton mobile testing platform, `/doctor` is described as running "read-only health checks on the Kobiton automate plugin (CLI, credentials, profile)."

Read-only means the checks look at the current state without writing changes to it. They cover three areas of the Kobiton automate plugin: the CLI (its command-line interface), the credentials, and the profile. Fetching and saving Kobiton credentials is the job of the plugin's other command, `/setup`.